In a growing chat, the last cacheable block moves with each turn, and a Rust developer using Claude API prompt caching may prefer not to tag a block by hand. The beta `anthropic` crate has a request-level option that caches up to that last cacheable block, with cache reads reported in `message.usage.cache_read_input_tokens`. The option is `params.cache_control(CacheControl::ephemeral())`.

```rust
use anthropic::types::messages::CacheControl;

let message = client
    .messages()
    .create(params.cache_control(CacheControl::ephemeral()))
    .await?;
println!("{:?}", message.usage.cache_read_input_tokens);
```